**The treasurer's question about a monthly ceiling**

A rowing federation uses Claude Platform for results summaries through the Claude API and for regatta-scheduling agents on Claude Managed Agents. Everything lives in the Default Workspace. The treasurer asks whether a single cap there protects against a bug that loops all weekend.

A workspace spend limit is the final backstop on what a whole workspace spends, but the Default Workspace is an exception to watch. There the limit can miss some usage, and Managed Agents sessions are one example. The organization's spend limit covers that usage, so the federation needs it in place for the scheduling agents to be capped. For a stop on one individual run, a Managed Agents session budget is a hard dollar limit.

These limits only cap damage. A results summary costs the same after the workspace limit is set as it did before.